**We run a directory that pulls listings from the official MCP Registry. Marketing wants the headline "We've partnered with the Official MCP Registry to provide this data." Any problem?**

Yes, that exact sentence is one the Registry's Terms of Service forbid. The term "Official MCP Registry" may appear only where it clearly refers to the Registry of Model Context Protocol servers and suggests no affiliation, endorsement or sponsorship.

Two other disallowed phrasings are "This is the website for the Official MCP Registry" and "We're the premier destination to view Official MCP Registry data."

A factual statement of origin is fine. You can write "This data comes from the Official MCP Registry," or something like "Acme Inc. keeps its data up to date by automatically pulling data from the Official MCP Registry."